**Q: Claude Academy nonprofit AI policy tutorial: one policy check at the start, or more?**

More than one. In the tutorial "Claude for nonprofits in action: AI policy," a development associate who takes care with donor information asks before connecting any tools and before sharing her donor list. Claude goes back to the organization's own AI use policy every time she asks and tells her what it says. A single check at the outset is not treated as covering the rest of the task. After those checks she connects the tools and provides the list, and Claude drafts the thank-you letters she needs, one per donor.